**Learning that a newer plugin version exists**

Trying to install a Claude Code plugin you already have started producing a useful hint on September 18, 2026. In version 2.1.277, if the marketplace carried a newer version, the output reported that and pointed to the `claude plugin update` command. The command that gained this message was `claude plugin install`.